"Apply professional presentation," Step 3.4 of the datapack-builder skill in the investment-banking plugin of Anthropic's financial-services repository, covers the look of the Excel data pack. It tells Claude to freeze the top row and first column on each data tab and to set appropriate column widths, typically 12-15 characters. Numeric data is right-aligned, while text and headers are left-aligned. The overall appearance should be clean and minimal.